Read AI, an AI meeting notetaker and meeting intelligence platform in the Claude marketplace, has an account requirement for use in Claude: the user needs a Read AI account. A paid subscription to Read AI is not a condition, because its listing says the integration works with both free and paid plans.